Suppose a Claude API organization on zero data retention plans to use Claude Fable 5.1 in three different Workspaces and has no express authorization from Anthropic to use it without retention. Retention must then be turned on three times, once per Workspace. Claude Fable 5.1 is a Covered Model, meaning it requires 30-day retention, and the Claude Console's data retention setting works Workspace by Workspace.